**Q: So I've let the clinical trial skill draft the first half of my protocol. What will it show me when it's done, and what do I do next?**

At the end of Step 2 (Protocol Foundation), the clinical-trial-protocol skill from anthropics/healthcare tells Claude to display a concise summary. It gives the intervention name, the protocol version and date, and the Step 2 completion status. It confirms the title page and Sections 1-6 as completed, reports the size of the protocol foundation file, and includes a DRAFT disclaimer. Two next steps are shown: review the protocol foundation, then continue to Step 3, which covers intervention details in Sections 7-8.